**"CLR Class Library (.NET Framework)" as the wrapper project type**

"CLR Class Library (.NET Framework)" is the Visual Studio project type named as the starting point for a C++/CLI wrapper, the bridge that exposes a native C++ library to C#. In the Zoom plugin's UI Integration Guide for Zoom Video SDK Windows, part of Anthropic's knowledge-work-plugins repository, the first setup step is to choose it through Visual Studio → New Project. The same step allows an alternative, which is adding `/clr` to an existing C++ project.